`git.repository_skills: false` has a narrow effect in self-hosted Claude Managed Agents. With the setting at `false`, your server no longer points agents to the skills that a repository contains, but agents remain able to read them. Those skills live in `.claude/skills`, and anyone able to commit to the repository can use them to instruct the agent. The setting therefore doesn't replace checking who can commit before you attach the repository.